An MCP (Model Context Protocol) proposal author who sees their link on a published agenda has two weeks until the Core Maintainer meeting. The final week before it brings asynchronous reviewer comments, which the author and sponsor answer while flagging questions that need discussion. The author, Working Group lead, or designated Core Maintainer then presents, a recorded vote opens, and the result with its follow-up is posted on the pull request and in the queue. This sequence is the formal SEP review of SEP-3398, accepted 2026-10-14, held only within the review window.